**Do a customer's own Claude organization settings follow requests we bill to them?**

*Since they're paying, I'd expect their data agreements and network rules to carry over.*

Several don't. Under Linked billing, the Claude Platform OAuth beta that lets your app bill Claude API requests to a customer's linked Claude organization, four customer-side arrangements have no effect on those requests:

* Zero data retention (ZDR)
* Business associate agreement (BAA)
* Customer-managed encryption keys (CMEK)
* IP allowlist

The requests run inside your organization, so the data retention and encryption keys in force are yours. The customer settings that do apply concern money: the spend cap they set for your app and their organization's monthly spend limit.